A QA tester has attached a server to her coding assistant, and it keeps failing. She can tell that something is wrong but has too little detail to work out the cause or to write a useful bug report for the server's author.

Claude Code 0.2.31 added an MCP debug mode for this kind of trouble. Claude Code is Anthropic's agentic coding tool for the terminal, and MCP servers are servers that users add to it. Running Claude Code with the `--mcp-debug` flag gave more information about MCP server errors:

```bash
claude --mcp-debug
```

With the flag on, the tester could reproduce the failure and read the extra information about the server's errors before deciding what to fix or report.